Daniel's Claude Code mod has a hook that kicks off a slow indexing routine he wrote himself. He worries about the case where a teammate interrupts Claude halfway through, because his routine has no way of knowing that nobody needs its result anymore.

Claude Code gives the hook a signal for this. In a mod hook, `next.signal` is an `AbortSignal` that aborts when the event being handled is abandoned, for example when the user interrupts. Daniel should hand it to anything long-running inside the hook. Here `buildIndex` is his own function, written to accept a signal and quit once it aborts:

```javascript
// Inside a hook with the signature ($, e, next)
await buildIndex(next.signal)
return next(e)
```

The signal is tied to the one event that the hook is handling. A hook also has a time limit on its own execution, so work that outlives an event belongs on a timer.